An enterprise AI system that needs both a stable automation core and an adaptive AI layer should use Zoom APIs and Zoom MCP (Model Context Protocol) together. The reasoning is that the two complement each other: deterministic system integrations are where Zoom APIs fit best, and AI-driven tool-based workflows are where Zoom MCP fits best. This advice comes from "APIs vs MCP Routing", a guide in the partner-built Zoom plugin in Anthropic's knowledge-work-plugins repository.